Picking up an initiation report in a new session means telling Claude where the earlier work is. A request such as "Use Task 3 with the model from yesterday at [path]" points the valuation task to a financial model, and "Use Task 5 with the research document at [path]" points report assembly to the company research. No such reference is needed when tasks share one session, since outputs carry over automatically. This is the session management rule of initiating-coverage, an equity research skill in Anthropic's financial-services GitHub repository.